Only those filesystem semantics that suit a client-server protocol are meant to be adopted for Model Context Protocol Resources, and each exclusion is to come with a written rationale. Reproducing the whole POSIX interface, or the full filesystem API of some other operating system, is not a goal. This boundary is set in the out-of-scope list of the charter for the MCP Filesystems Working Group.